"We want to host the agent ourselves," says the lead of a team building a code migration tool. One engineer takes that to mean the machines where commands execute. Another takes it to mean the place where conversations are saved. Their planning meeting goes in circles.

Claude Managed Agents separates these into two parts that a customer can host. The first is the sandboxes: containers, VMs, or other isolated workspaces in which an agent's tools run commands and work on files. The second is the service, which consists of the API, the agent loop, and the storage for agents, sessions, and session history.

The first engineer is describing sandboxes, and the self-hosted sandboxes option moves only that part to the team. The second is describing the service, which the team hosts, along with the sandboxes, under self-hosted Managed Agents.